**Project tag reports across child organizations**

To report on project tags for organizations that sit under a parent, query the Usage and Cost Analytics API with the Analytics API key of each child organization. Project tag reporting is in beta, and it rejects the parent-level approach: whether the request groups by a project tag or filters by one, authenticating with the parent organization's key leads to a `400` error.